**Q: When did Claude Mythos 5.2 show up in GovCloud, and who is it for?**

Anthropic announced on November 30, 2026 that Claude Mythos 5.2 was available in AWS GovCloud (US). The announcement was aimed at U.S. public sector security teams, which could apply from that point to work with the model for cyber defense. The model is reached through Amazon Bedrock in AWS GovCloud (US). Availability in this case meant that teams could apply for access: Claude Mythos 5.2 is for eligible, verified teams, and the application goes through Anthropic's Cyber Verification Program.